**Q: My plan is to have a bunch of worktree sessions report to one main Claude Code session. I figure the incoming messages just pile up without limit until Claude gets around to them. Right?**

The queue is bounded. A Claude Code session receiving cross-session messages (text that Claude in another of your sessions writes to it) queues at most 50 accepted messages for Claude to read.

That limit belongs to the loop throttling in the receiving session, which also rate-limits repeated messages per sender and drops identical repeats arriving within a short window. A related limit applies at the sender: once a rapid burst to a session on the same machine reaches what its inbox accepts, Claude Code refuses further sends. Asking each worktree session for one consolidated report keeps the message count down.